Message threads, a feature of the Messages API, relies on Anthropic keeping the conversation between turns so that the client can send only new messages. Anthropic states how it keeps that data: "Between turns, we hold each thread in memory, where it's encrypted and not written to disk." A thread here is the conversation started by the first request that uses the feature.